**Why GitHub pull request reviews prompt every time in Claude Desktop**

In a third-party Claude Desktop deployment, a person may be asked for approval on a comment-only pull request review or a thread resolve even though `toolPolicy` allows the tool. That behavior dates from v4.29.0 (2026-10-27) and covers `managedMcpServers` entries set to `server: "github"`. The tool involved is `pull_request_review_write`, which that release changed to ask on each call. If Claude Desktop has no way to display the prompt, it refuses the call. Blocking the tool through `toolPolicy` remains possible.